Common misconceptions, prior knowledge requirements and quiz questions are among the materials that a teacher working with Claude on England's national curriculum can bring into a conversation. Keywords, high-quality explanations and cross-phase topics are available too. All six types of content appear in the Claude marketplace listing for the connector that supplies them, the Oak National Academy connector.